Nimble's Web Expert skill, which fetches, searches, maps and crawls the live web for Claude, returns its results as structured data tables. For difficult pages, the skill uses what the plugin's Claude marketplace listing calls "automatic render-tier escalation." The escalation is automatic, and the condition attached to it is that the page is a difficult one. Web Expert is one of two skills in the Nimble plugin.